The briefing guide for the weekly-prep-brief skill, part of the partner-built Common Room plugin, separates cancelled meetings from meetings of uncertain status. Claude is to exclude a cancelled meeting silently, so the brief does not mention it. If the status of a meeting is unclear, the guide says to include it together with the note "[Status unclear — confirm this meeting is still on.]"